**When brand rules outgrow a short memory entry**

A few tone and terminology rules fit in one saved message to @Claude, but a whole style guide is too much for that. Saved entries are meant to stay short, so the guide shouldn't be retold in Claude Tag's channel memory for the Slack channel. The team should leave it as a document and give Claude Tag access to it, either by posting a link in the channel or by keeping the file in a connected tool that Claude is able to read.